Priya maintains a Claude Code plugin for her web team, and its automated checks already live in `hooks/hooks.json`. A colleague has written a second batch of checks in a separate file, and Priya has been pasting them into her own file by hand after every change.

She can stop copying by using the `hooks` key in the plugin manifest, `.claude-plugin/plugin.json`. That key accepts three forms: a path to a `.json` file, an inline hooks object shaped like `hooks` in `settings.json`, or an array that mixes the two. Whatever she declares is merged with `hooks/hooks.json` when that file exists, so her original hooks keep loading.

```json
{
  "name": "web-checks",
  "hooks": "./config/extra-hooks.json"
}
```

The path is relative to the plugin root and must start with `./`. The referenced file needs a top-level `"hooks"` key around its event map.